# Reg Monitor: What the Template Does and What Its Output Means

Reg Monitor (`reg-monitor`) is a Claude Managed Agent template published in Anthropic's claude-for-legal GitHub repository. Its job has four parts. It checks regulatory feeds on a schedule, filters what it finds against a materiality threshold chosen by the team that deploys it, runs a quick gap check against that team's policy library for items ranked always material, and writes a digest.

The directory is a cookbook, meaning a starting point that a team adapts, for creating the agent through `POST /v1/agents`. The same underlying material also powers the regulatory-legal plugin's `reg-change-monitor` Claude Code agent and its `reg-feed-watcher` and `policy-diff` skills.

Two limits shape how the digest should be read, and the template's README states both before its deployment steps.

The first concerns the filter. Because it applies a configurable threshold rather than legal judgment, digest items are screened leads, not legal conclusions. A change labeled "informational" may still matter to the business, and a change labeled "material" may turn out not to apply. The README tells teams to review every digest and leaves to a licensed attorney the decision on whether an item calls for action, disclosure, a policy change or escalation.

The second concerns the gap check, which uses heuristics to compare new regulatory text with the policy library. This is a first pass and does not amount to a legal assessment of whether the rule applies. When the check reports a "gap", a lawyer has a lead to evaluate. When it reports "aligned", compliance has not been certified.